**Paycor WISE Assistant: summarizing, explaining and drafting**

Paycor WISE Assistant is a plugin that lets Claude work with Paycor information. Once it is added, Claude can summarize and explain the Paycor information that is available, with reports and process guidance given as examples in the marketplace listing. Claude can also help draft or transform HR-related content, and that help is based on accessible information. The listing heads this benefit "Turn information into understanding."